**Q: Logo Generator plugin for Claude: it comes with two pieces, right?**

Yes. The Claude marketplace listing for Logo Generator names two included components. The first is Logo Generator Megascenes, which connects to megascenes.com. The second is `brand-mark-drawing-megascenes`, which is described as being for cases when a person wants a finished vector brand mark, made with MegaScenes and handed over as a file link. Both belong to one plugin, which draws a vector symbol and wordmark from your brand name and palette and saves them in your MegaScenes library.